**Q: A coworker told me Asana's advanced task search isn't open to every account. True? And what can it filter and sort on?**

Your coworker is right. The asana-api skill's endpoint reference in anthropics/claude-tag-plugins marks `GET /workspaces/{workspace_gid}/tasks/search` as premium only. This Asana REST API endpoint filters on `text`, `assignee.any`/`.not`, `projects.any`/`.all`/`.not`, `sections.any`, `tags.any`, `completed`, `due_on` (also `due_on.before` and `due_on.after`), `created_at.*`, `modified_at.*`, `is_subtask` and custom-field predicates written as `custom_fields.{gid}.*`. Sorting uses `sort_by`, which accepts `due_date`, `created_at`, `completed_at`, `modified_at` or `likes`, along with `sort_ascending`.